Looking over a draft agent for a ferry timetable app, a developer sees the schedule server's address declared once. Now she wonders whether the list of tools needs that address typed a second time.

It needs the server's name. In Claude Managed Agents, an MCP server is a remote server that provides tools, and the agent declares it under `mcp_servers`. The `mcp_toolset` tool type goes in the agent's `tools` array and refers to the declared server through `mcp_server_name`. In the JSON body of `POST https://api.anthropic.com/v1/agents`, sent with the beta header `anthropic-beta: managed-agents-2026-04-01`:

```json
{
  "name": "Ferry Timetable Agent",
  "model": "claude-opus-5-6",
  "mcp_servers": [
    { "type": "url", "name": "my-tools", "url": "https://my-mcp-server.example.com/sse" }
  ],
  "tools": [
    { "type": "mcp_toolset", "mcp_server_name": "my-tools" }
  ]
}
```

The string `my-tools` appears twice and forms the link: the toolset points to the `mcp_servers` entry whose `name` has that value. The URL appears only in the server declaration.